`limit` is an optional number in the query string of `GET /v1/organizations/cost_report`, the Claude API's legacy endpoint for organization costs. It caps how many time buckets one response contains. The default is 7, the smallest accepted value is 1 and the largest is 31. Because each bucket spans one day, `limit` is in effect the most days that a page can cover.

```bash
curl -G https://api.anthropic.com/v1/organizations/cost_report \
    -H 'anthropic-version: 2026-10-21' \
    -H "Authorization: Bearer $ANTHROPIC_API_KEY" \
    -d 'starting_at=2025-08-01T00:00:00Z' \
    -d 'limit=31'
```